The (+) button in Claude's chat bar opens a way to browse for files and upload them to the conversation. It is one of two upload methods in a Claude chat; the alternative is dragging files and dropping them into the chat box area. An instructor building course materials can use either one to add items such as a JPEG photo of handwritten notes or a PDF class syllabus.